Developers of a school's lesson-planning tool are blocked by Google from the Claude Console for Claude Models on Google Cloud (Anthropic managed). An administrator with the **Service Settings** privilege can allow the app in the Google Admin console:

1. Go to **Security > Access and data control > API controls** and click **Manage App Access**.
2. Under **Configured apps**, click **Configure new app**.
3. Enter this client ID, click **Search**, and click the app:

   ```text
   713353885684-ipfv4m15r2hpjl35kb76napu1lghk3mc.apps.googleusercontent.com
   ```

4. Set **Scope** and click **Continue**. To cover the people with `roles/claude.admin`, click **Select org units**, click **Include organizations**, select their organizational units, and click **Select**. To cover everyone, leave the top organizational unit selected.
5. Choose **Specific Google data**, **Limited** or **Trusted** for **Access to Google data**, then click **Continue**.
6. Review the settings and click **Finish**.

The change can take up to 24 hours.